An incident-response assistant on Sonnet 5.5 rewrites old log excerpts between requests to keep them short. The on-call engineer who maintains it asks what the rewriting actually costs: a quiet loss or a visible failure.

On the Claude API it is one of those two. Sonnet 5.5 has preserved thinking, meaning each `thinking` block's `signature` records the conversation before it, and the API requires the resent conversation to match. When an integration rewrites earlier turns between requests, the outcomes are:

- `drop_block`: the reasoning after the edit point is lost.
- `error`: the request fails.

For the assistant, the first outcome discards what the model had reasoned since the shortened excerpt, and the second stops that request. Leaving the earlier excerpts as they were sent and appending new turns avoids both.